**The receipt type has a `cancelled` field, but I never see it after calling `interrupt()`. Am I missing something?**

No, that's expected. The `cancelled` list in `SDKControlInterruptResponse` is filled in when an `interrupt` control request carries `cancel_queued: true`, which cancels the pending messages along with the interrupt. The TypeScript Agent SDK's `interrupt()` method never sends `cancel_queued`, so the receipts it resolves with come without `cancelled`.

A client that drives the CLI's control protocol directly can set that flag, on Claude Code v2.1.219 or later where the `interrupt_cancel_queued_v1` capability is advertised. When you call `interrupt()`, pending messages are reported under `still_queued`.